**The `plugin_installation_setting` object**

Each item that List Plugin Installation Settings returns in the Claude API's Plugins API (Claude Enterprise organizations only) has six fields. `type` is always `plugin_installation_setting`, and `plugin_id` is the Plugin's ID. `target` says whose setting it is, and `installation_preference` is the setting held. `created_at` marks when the target was first given a setting for this Plugin, and `updated_at` marks when its setting last changed.

```json
{
  "created_at": "2026-03-14T09:26:53.589793Z",
  "installation_preference": "auto_install",
  "plugin_id": "plugin_01JyHfbRkZvD1gW7oTqXc3Ne",
  "target": {
    "type": "organization"
  },
  "type": "plugin_installation_setting",
  "updated_at": "2026-03-14T09:26:53.589793Z"
}
```